Fast mode on the Claude Opus line, which raises output tokens per second by up to 2.5x for a premium, has two price levels. Claude Opus 5.6 and Claude Opus 5.5 are billed $8 per million input tokens and $40 per million output tokens. Claude Opus 5 is billed $10 for input and $50 for output, and its fast mode is in research preview. For Opus 5.6, the $8 / $40 prices apply on Claude Models on Google Cloud (Anthropic managed), while Google Cloud sets the price on the Google managed offering.